**Keeping user imports working after a rename**

Users of Anthropic's Python SDK import exported symbols by name, so deleting or renaming one would make those imports fail. For that reason the CLAUDE.md guide in `anthropics/anthropic-sdk-python` tells contributors to leave exported symbols in place, and, where a rename does happen, to bind the former name to the new one as an alias. The file `types/web_search_tool_20250305_param.py` has a working case in the line `UserLocation = UserLocationParam`.